**Will `x-should-retry` ever be `true` when a Compliance API delete says Anthropic can't establish where the data is stored?**

Never. That 503 has the error code `organization_data_location_unknown`, and its `x-should-retry` response header is always `false`, so sending the request again returns the same response. The full message reads:

```text
Anthropic cannot establish where an organization's data is stored, so nothing was deleted.
```

It can come from the two deletes in the new projects experience: `DELETE /v1/compliance/apps/projects/{project_id}` on a project, and `DELETE /v1/compliance/apps/chats/files/{claude_file_id}` on one of its files. An earlier call might already have deleted the project, so check that. When the content still has to be deleted, take it to your Anthropic representative and include the value of the `request-id` response header.